# Three security hooks compared: rate limiting, audit logging, secret detection

Alongside its examples for Slack, database and metrics integration, the advanced reference (`references/advanced.md`) of the hook-development skill in the plugin-dev plugin (`anthropics/claude-plugins-official`) gives three security patterns for Claude Code hooks. Each is a bash script that reads the hook's JSON input with `input=$(cat)`.

| Pattern | What it uses | What it writes | Exit code |
|---|---|---|---|
| Rate limiting | The current minute and a stored count | `/tmp/hook-rate-$$`, or a denial on stderr | 2 if the count is over 10 in the same minute, otherwise 0 |
| Audit logging | Tool name and full input | A line in `~/.claude/audit.log` | Always 0 |
| Secret detection | `.tool_input.content` | A denial on stderr when the pattern matches | 2 on a match, otherwise 0 |

The rate limiter remembers state between calls. It saves the minute from `date +%Y%m%d%H%M` together with a count, and resets the count to 1 once the minute changes. When the count within one minute is greater than 10, it emits `{"decision": "deny", "reason": "Rate limit exceeded"}`.

Audit logging makes no decision at all. It appends a timestamp from `date -Iseconds`, the user, the tool name and the input, separated by pipes:

```bash
echo "$timestamp | $USER | $tool_name | $input" >> ~/.claude/audit.log
```

Secret detection judges each input on its own, with no stored state. Its pattern looks for a keyword such as `password` or `token` followed closely by 20 or more alphanumeric characters:

```bash
grep -qE "(api[_-]?key|password|secret|token).{0,20}['\"]?[A-Za-z0-9]{20,}"
```

A match produces `{"decision": "deny", "reason": "Potential secret detected in content"}` on stderr.